**Choosing a file format for an agent's records**

A developer running Claude on a fitness-tracking app keeps everything in one notes file: which tests pass, which tasks are done, and loose remarks about what to try next. Status entries appear in a different style each session, so they are hard to compare.

Anthropic's state management guidance for current Claude models separates two kinds of record. Structured information, such as test results or task status, belongs in JSON or another structured format, because that makes the schema requirements (the expected fields and shape) explicit to Claude. General progress and context work well as freeform, unstructured text.

She splits the file. Test status goes into `tests.json` with entries such as:

```json
{ "id": 1, "name": "authentication_flow", "status": "passing" }
```

Her looser commentary moves to `progress.txt`, written as plain notes about finished work and next steps.